**Matching text in a plugin eval trace**

Searching a run's trace in Claude Code's `claude plugin eval` takes an explicit choice, because with no target set the pattern is tested against `last_message`. After setting `target` to `trace`, account for escaping: the trace is JSON per line, and a quote character shows up there as `\"`. For a match that ignores case, write `flags: i`. The inline form `(?i)` doesn't work, since the pattern is a JavaScript regular expression. These three checks, target, escaping and syntax, cover the usual mismatches of the `regex` grader type.